**`PreToolUseHookInput` and casting in TypeScript hooks**

`PreToolUseHookInput` is the specific input type for `PreToolUse` hooks in the TypeScript Claude Agent SDK. Inside a hook callback, you cast the `input` parameter to it for type safety. Its `tool_input` field is typed as `unknown` by the SDK, so a second cast, such as `as Record<string, unknown>`, is used before reading properties like `file_path`.

```typescript
import { HookCallback, PreToolUseHookInput } from "@anthropic-ai/claude-agent-sdk";

const protectEnvFiles: HookCallback = async (input, toolUseID, { signal }) => {
  const preInput = input as PreToolUseHookInput;
  const toolInput = preInput.tool_input as Record<string, unknown>;
  const filePath = toolInput?.file_path as string;
  return {};
};
```